# Worked example: three pull requests under one Claude Approvals policy

A team has merged this Claude Approvals starter policy, "Let Claude approve when Code Review passes", into its default branch. Claude Approvals is the GitHub check that says who still has to approve a pull request.

```yaml
# .claude/approvals.yml
version: 1
mode: observe
rules:
  - purpose: "A change takes two people. When Claude's review passes, one is enough and Claude approves."
    paths: ["**"]
    verdict: { claude: comments, seats: 2 }
    override:
      - { if: "claude/code_review = pass", verdict: { claude: approves, seats: 1 } }
  - purpose: "A change in a .claude folder takes two people."
    paths: ["**/.claude/**"]
    nested: inherit
    verdict: { claude: comments, seats: 2 }
```

Maya opens three non-draft pull requests into the default branch. Each one shows a **Claude Approvals** check whose title starts with **(observe mode)**. Because of `mode: observe`, the setting that both starter policies begin with, these checks preview the policy's decision and normally count as passing.

Once the policy is enforced, the three would usually resolve as follows:

1. **A fix in `src/`, with `claude/code_review` reading `pass`.** The first rule's `override` applies. The requirement falls from two people to one, Claude approves, and Maya as author is enough.
2. **A refactor in `src/` that does not pass Claude's review.** The override's condition is unmet, so the first rule's two people stand. One person besides Maya has to approve.
3. **An edit under `.claude/`, with the review passing.** The second rule asks for two people, so the author-only outcome does not extend to this change.

When the team later edits the policy, it leaves `claude/code_review` in a rule whose `paths` match the files it wants reviewed. That keeps automatic Code Reviews running in observe mode and under enforcement.